**Appended messages as a substitute for system prompt edits**

An appended message adds information at the end of a Claude API conversation and leaves what was already sent unchanged. Under preserved thinking, on models such as Claude Haiku 5.5, it replaces two kinds of system prompt edit. A mode's instructions (plan, read-only) are delivered this way instead of swapping the prompt in place. When callable tools are named in the system prompt behind one generic dispatcher tool, the prompt stays fixed and each change is announced in an appended message: "You can now call X".